Yuki administers PingOne for a manufacturer on a Claude Enterprise plan. Single sign-on already works, and she now wants PingOne to send user accounts to Claude rather than having someone maintain them separately.

SCIM provisioning does this, and her plan qualifies: it is available on Enterprise plans and eligible Console organizations only, not on Team plans. In PingOne, Yuki opens the settings of the Claude application and goes to the Provisioning tab. There she enables Outbound Provisioning and enters two values, the SCIM endpoint URL and the access token. Both come from the WorkOS setup flow in Claude's Identity and access settings, at claude.ai/admin-settings/identity for her Enterprise plan. She then maps `emails[primary].value` to the PingOne Email Address attribute, matching the attribute used in SAML.